**Identifying an unlabeled Anthropic secret in your vault**

While cleaning up a shared secrets manager, you find an entry named only "anthropic". Its value begins like this:

```
sk-ant-admin01-
```

That prefix marks a Console Admin API key, a credential that lets a program manage a Claude Console organization (`platform.claude.com`). Several practical points follow.

*Treat the vault copy carefully.* The Claude Console displays the full secret a single time, when the key is created. Whoever made the key did the right thing by copying it into a secrets manager, and you can't view the complete value in the Console again.

*Don't think of it as one colleague's key.* A Console Admin API key is a stored secret owned by the organization, not by an individual. It suits two kinds of consumer, so look for those first: automated jobs that have no identity provider, and tools that accept nothing but a key.

*Rule out your chat and agent services.* Claude Platform has two kinds of API key, each named for its main job. Developer API keys work with the APIs that call Claude, such as Messages, Files, and Managed Agents. Admin API keys work with the APIs that manage and report on an organization, such as the Admin API and the Compliance API. Since an Admin API key can't call Claude, no service is sending messages with this secret.

*Look on the right Console page.* The entries on the **API keys** page are Developer API keys, which the Console calls simply "API keys". Console Admin API keys are created on the separate Admin keys page (`platform.claude.com/keys/admin-keys`). The two kinds are still related: a program holding your vault's secret can manage those Developer API keys through the Admin API.